The `PreModelSwitch` hook output in the TypeScript Agent SDK has two optional fields, `permissionDecision` and `permissionDecisionReason`. For `permissionDecision`, `"allow"` lets the model switch proceed, `"deny"` cancels it, and `"ask"` asks the user to confirm. The confirmation prompt appears only for `/model` in an interactive session. On every other surface, `set_model` requests included, `"ask"` counts as a refusal.

```typescript
const output: SyncHookJSONOutput = {
  hookSpecificOutput: {
    hookEventName: "PreModelSwitch",
    permissionDecision: "deny",
    permissionDecisionReason: "...",
  },
};
```